A data engineer keeps a hook in Claude Code that writes a log line whenever it runs. She switches effort levels during the day and wants each line to record which level was active, without noting it by hand.

Since Claude Code 2.1.133, hooks receive the active effort level in two ways. One is the `effort.level` field in the hook's JSON input, which suits a script that already parses that input. The other is the `$CLAUDE_EFFORT` environment variable, which suits a short shell script:

```bash
echo "effort: $CLAUDE_EFFORT"
```

The variable also reaches beyond hooks. Commands run through the Bash tool can read `$CLAUDE_EFFORT` too, so a build or data script launched that way can print the same value in its own output.